No comparison flipped and no tie broke when Anthropic removed suspect problems from its SWE-bench Pro subset and counted again. The exercise covered the results on prompt caching, model choice, effort, model upgrades and re-running failures for Claude models. No cost ratio moved more than 11% of its value, and score gaps moved less than 2 points. The suspect problems were those where a model judge saw strong signs of reproduction from training. Unflagged problems might also have been seen in training, so this recall check does not rule the effect out.